Mara maintains a small JavaScript library and lets Claude Code run her build commands inside its sandbox. Each time one of those commands reaches the npm registry, she gets asked to approve the connection, and she has approved the same destination many times.

The setting she wants is `sandbox.network.allowedDomains`. It pre-allows domains for outbound traffic from sandboxed commands, so the sandbox doesn't prompt for them. The value is an array of strings. Each string is a domain, a wildcard pattern, or an IP literal, and any of them can end in a `:port` suffix.

```json
{
  "sandbox": {
    "network": {
      "allowedDomains": ["*.npmjs.org"]
    }
  }
}
```

By default the key is unset. With no list in place, her permission mode decides what happens to each new host a sandboxed command tries to reach.